Gustavo recently took over as Organization Owner for his research institute's Claude Enterprise organization. A scientist asks whether she may install an add-on for single cell analysis in the Claude Desktop App, and he does not know whether his predecessor limited such add-ons. The setting to check is the Desktop Extension Allowlist, which restricts the desktop extensions that users in a Team or Enterprise organization can access. Gustavo finds it by opening Admin settings > Connectors, clicking the "Desktop" tab at the top, and looking at the "Allowlist" toggle. With the toggle on, he has to add an extension such as 10x Genomics to the team. With it off, all users can already access the Desktop Extension directory.